A shopping mall operator has two places where candidate answers must be sorted by how well they fit a question. One is a leasing team's document finder, where the top result should be right. The other is a voice kiosk where visitors stand waiting, with heavy traffic and a tight budget.

Both call for a reranker, a model that takes a query and a list of documents and returns them ranked by relevance. Claude Platform developers can get one from Voyage AI by MongoDB, a third-party provider, and call it with `rerank()`.

For the leasing finder, `rerank-3` fits: it has the highest accuracy and is recommended for most applications. The kiosk is the case for `rerank-3-lite`, which is optimized for latency and cost. If existing code names `rerank-2.5` or `rerank-2.5-lite`, those are the previous generations of `rerank-3` and `rerank-3-lite`. All four have a 32,000-token context length.